**Deciding on a Claude Code tool call before it is processed**

To step in on a tool call in Claude Code, a hook needs to run once the tool's parameters exist but while the call is still unprocessed. Four decisions are available at that moment: allow, deny, ask, or defer. The hook event that occupies this point in the agentic loop and offers those choices is PreToolUse.